**Why an edited conversation history can get a request rejected**

A provider can turn down a Claude Desktop on 3P request when earlier `system`, `tools`, or `messages` content no longer matches what it was when Claude produced a thinking block. The session resends thinking blocks from previous turns, and on certain models the provider has bound each block to the content that came before it. Models that work this way are described as having preserved thinking, and an LLM gateway serving them has to take that binding into account.